**Q: A former colleague says he can sell me some of his Anthropic common stock privately. I assumed only preferred shares had restrictions. Is that right?**

No. Anthropic's bylaws place transfer restrictions on both classes, its preferred stock and its common stock. The deciding condition is approval by Anthropic's Board of Directors. A sale or transfer that the Board has not approved is void, and Anthropic will not recognize it on its books and records. The rule covers more than the shares themselves, because it also applies to any interest in Anthropic stock. Your colleague's common shares therefore fall under the same approval requirement as preferred shares, and a private deal between the two of you would be void without the Board's approval. This is general information, not legal or financial advice.